`type` and `name` play different roles in the definition of the Claude API's code execution tool, and both are fixed fields. `name` has exactly one valid value, `code_execution`. `type` selects the tool version, for example `code_execution_20250825`:

```json
{
  "type": "code_execution_20250825",
  "name": "code_execution"
}
```

The other current versions are `code_execution_20260120` and `code_execution_20260521`. Every model that supports the tool accepts all three `type` values.